**Q: I figured a design prompt should pull in a JavaScript animation library for every page, static HTML included. Is that what Anthropic's example tells Claude to do?**

No. Anthropic's sample `<frontend_aesthetics>` system prompt, offered for frontend work with models such as Claude Opus 4.5 and Claude Opus 4.6, gives CSS-only solutions priority for HTML. The Motion library is for React, and only when it is available.

```text
- Motion: Use animations for effects and micro-interactions. Prioritize CSS-only
solutions for HTML. Use Motion library for React when available. Focus on high-impact
moments: one well-orchestrated page load with staggered reveals (animation-delay)
creates more delight than scattered micro-interactions.
```

Animations are wanted for both effects and micro-interactions, but the emphasis is on high-impact moments. One carefully orchestrated page load, with elements revealed in sequence through `animation-delay`, is rated above small touches scattered around the page.